Two questions often follow once a Claude API response has supplied an ID in `anthropic-workspace-id`. Which Developer API keys are scoped to that workspace? Match the ID against each key's `scope` field, which also carries the ID when a key is scoped to the default workspace. Is it the default workspace? Send the ID to Get Workspace with an Admin API key and look for `"name": "Default"`. Both checks belong to the Admin API.